`{"type": "disabled"}` is a value of the `state` parameter in the Claude API's Update a Telemetry Destination endpoint (`TelemetryDestinationStateDisabledParams`). It stops deliveries to the destination, an organization's OpenTelemetry export target. Spans produced while the destination is disabled aren't delivered later. If the destination was already disabled when the request arrives, it keeps its `reason`.

```json
{"state": {"type": "disabled"}}
```